An agent that has learned something in a private context creates a risk that someone else could access that information through it. Asana minimizes this risk while still letting agents reach public content broadly: the company says that what an agent can effectively access is limited by the permissions of whoever triggers it. The limit is an extra safeguard on Asana's AI agents, added on top of the explicit access controls that apply to them and to human users alike.